"Lets API keys perform sensitive actions" describes a Claude Console organization setting that overrides the default introduced on January 7, 2027, under which API keys can't take actions such as inviting members. On that date Anthropic switched it on for most organizations whose keys had recently taken these actions, so that existing scripts would keep working. It grants more than invitations: API keys can also manage admins while it is on, which is why an admin should review it.